**Q: The MacCoss Lab keeps its Claude context in a separate repo. So putting it in the code repo is a mistake?**

It isn't. Brendan MacLean, principal developer of the protein analysis software Skyline, moved all AI context into its own repository, pwiz-ai, for reasons drawn from his project: context grows at a different speed than the code, it applies across all branches and time points, and keeping it inside the code repository was becoming limiting. Anthropic's article on his use of Claude Code says that keeping context in the same repository is a valid alternative. What matters is that the context is versioned, maintained and available when needed, whichever repository holds it.